Nisha Taylor maintains a small HTTP wrapper that her company's services use to talk to the Claude API. She is adding a method that removes a skill and wants to know which request headers the wrapper should let callers pass in.

For Delete Skill (`DELETE /v1/skills/{skill_id}`, in the beta API reference), three headers are defined, and all three are optional:

- `anthropic-version`, a string
- `anthropic-beta`, an array of AnthropicBeta values
- `anthropic-workspace-id`, a string

Nisha exposes each one as an optional argument on her method. Anthropic's curl examples for this endpoint send `anthropic-version: 2026-10-21`, and the example for Claude Platform on AWS also sends `anthropic-workspace-id`. Credentials are a separate matter: on `api.anthropic.com` the example authenticates with `Authorization: Bearer $ANTHROPIC_API_KEY`.